A tour operator's walking-route narrator loops over a list of experimental Claude features and emits one header line for each. Against the Claude API, all of them took effect. Deployed on Claude Models on Google Cloud (Google managed), only one does.

The loop produces this:

```http
anthropic-beta: feature1
anthropic-beta: feature2
```

The Claude API reads every `anthropic-beta` header, the header that names the beta features to enable. Claude Models on Google Cloud (Google managed) reads just one and ignores the rest, so betas in the other lines are never applied. The remedy is to join the names with commas and send a single header:

```http
anthropic-beta: feature1,feature2
```

The names themselves need no translation, since a beta is called the same on every platform that accepts it. Not every platform accepts every beta, so that is a separate thing to confirm.